**Release checklist for a custom sandbox image (self-hosted Claude Managed Agents)**

Go through these items before an image of your own starts serving sessions. The image is what each session's container runs, and the worker inside it (`ant beta:worker run`) carries out the agent's tool calls.

**Tools installed**

- [ ] Git is version 2.38 or later.
- [ ] `curl` and `jq` are present.
- [ ] ripgrep is present, since the worker's `grep` tool searches with it.
- [ ] On Kubernetes only: `nc` supports `-z`, `-w`, and IPv6. The sandbox's startup checks call it.

**Shell configured**

- [ ] The Dockerfile sets `histchars`, `HISTFILE`, `INPUTRC`, and `TERMINFO` with the lines below.
- [ ] Those lines come earlier than any `USER` line.
- [ ] The terminfo path suits the base image. `/etc/terminfo` is the value for Alpine with `bash` installed.

```dockerfile
ENV histchars=
RUN printf '\nset disable-completion on\n' >> /etc/inputrc
ENV INPUTRC=/etc/inputrc TERMINFO=/etc/terminfo HISTFILE=/dev/null
RUN test -r /etc/terminfo/d/dumb
```

**Scripts copied from the release archive**

- [ ] `image-build/with-repositories.sh` is installed as `/usr/local/bin/cma-with-repositories`. Its job is to clone one session's repositories.
- [ ] `image-build/with-egress.sh` is installed as `/usr/local/bin/cma-with-egress`. When the server runs an egress gateway, this script points the session's tools at it.
- [ ] Both files are executable.

With the top of the archive as the build context, that can look like this:

```dockerfile
COPY image-build/with-repositories.sh /usr/local/bin/cma-with-repositories
COPY image-build/with-egress.sh /usr/local/bin/cma-with-egress
RUN chmod +x /usr/local/bin/cma-with-repositories /usr/local/bin/cma-with-egress
```

**Start command**

- [ ] The two scripts precede the worker's command, so they run first: `cma-with-egress cma-with-repositories ant beta:worker run ...`
- [ ] If the image runs the archive's `kubernetes/sandbox/worker.sh`, leave the previous item unchecked. That script already launches the worker behind both wrappers.